**Dropping `org_` and avoiding the internal organization**

Two mistakes are possible when a platform identifies itself in a customer's key instructions. One is using its internal organization when the one that handles customer traffic is required. The other is keeping the `org_` prefix, since only the bare UUID belongs there. The correct ID is listed in the Claude Console under organization settings. It replaces the `<ORGANIZATION_UUID>` placeholder throughout `customer-key-setup.md`, the file that guides a customer through creating a key for Enterprise Frontier Safeguards (EFS) on Claude Platform.